**What `Bash(git * main)` matches**

`Bash(git * main)` is a Claude Code Bash permission rule whose `*` stands in for the git subcommand and every option before it. It therefore matches merges, pushes, and commands using `-c`, an option that makes git run a program you name. It does not match `git log`. As an allow rule it draws a startup warning, because the wildcard comes before the subcommand.

```
matches:        git merge main
matches:        git push origin main
matches:        git -c core.fsmonitor=<script> diff main
doesn't match:  git log
```